Prompt caching in a batch targets the prefix, the leading part of a prompt, that several requests have in common. Used with Claude's Message Batches API, which processes Messages requests asynchronously, caching such a shared prefix reduces cost and latency. One caveat comes from the asynchronous design: batch requests can be processed concurrently and in any order, so cache hits are provided on a best-effort basis and are not guaranteed for each request.